The Code with Claude session about teaching agents to learn from your team includes the subject of closing the feedback loop between a team and its agent. As the session's claude.com page puts it, the aim of closing that loop is that "team judgment flows back automatically," so the judgment of the people on the team returns to the agent.